To check how Claude reached an answer in the Claude app, you can read a summary of its thought process and the way it approached the problem, as long as thinking is enabled. Two elements show up in that case. One is an indicator with a timer that counts Claude's processing time. The other sits above the response and expands when clicked; like the indicator, this section is labeled "Thinking".